The ticket says "make the vectors smaller," and a developer on a home-renovation advice site is unsure whether that means fewer numbers or lighter numbers. The site's Claude assistant searches embeddings, numerical vectors of meaning, from Voyage AI (a third-party provider; Anthropic has no embedding model).

Voyage AI has a separate parameter for each reading:

- Lighter numbers: `output_dtype` applies quantization, lowering the precision of each value, for example from 32-bit `float` to `int8`. Only supported models allow it, and the Atlas Embedding and Reranking API reference lists which.
- Fewer numbers: `output_dimension` returns a shorter vector. It applies to models that support multiple output dimensions, such as `voyage-4` or `voyage-code-4`.

Here the `voyageai` Python package requests 256 dimensions instead of the default 1024:

```python
import voyageai

vo = voyageai.Client()
embds = vo.embed(
    ["How to grout a tiled floor"],
    model="voyage-4",
    input_type="document",
    output_dimension=256,
).embeddings
```